**Annotated template: gap entries in the sweep report**

The `policy-monitor` skill of the ai-governance-legal plugin (anthropics/claude-for-legal) reports AI policy gaps in a template titled "AI Policy Monitor — Sweep Report". Its header lines are:

```markdown
**Date:** [date]
**Outputs scanned:** [N files] | **New since last sweep:** [N files]
**Gaps found:** [N] REQUIRED | [N] ADVISABLE
```

The body runs through REQUIRED updates, ADVISABLE updates, No action needed, Use case registry sync and Next steps. The registry sync section suggests entries for approved use cases that are not yet in the registry.

An ADVISABLE entry, used where the policy is silent but not in conflict, has this shape:

```markdown
### [Gap name]

**Source:** [filename]
**What's happening:** [description]
**Current policy:** [quote or "Silent"]
**Suggested language:**
> *Add to / update [section]:*
> "[Drafted text]"
```

A REQUIRED entry has the same fields plus a **Gap** line for what is missing or inconsistent. Its policy field shows a quote or "No coverage", and its drafted text is to be specific and consistent with the house style of the actual policy.

The skill's illustrative ADVISABLE case shows what would fill such an entry. An AI Impact Assessment (AIA) approved an AI feature for customer support drafts, while the policy says only "we use AI to improve our products and services." The feature is technically covered, but the sentence is vague, so more specific wording is advised to let customers know what they are interacting with.

Above the title, the template carries a notice that the sweep inherits the privilege/confidentiality status of the AIAs, triage results and vendor AI reviews behind it. It says to distribute deliberately, since sending gap findings outside the privilege circle can waive privilege on those underlying assessments.